The `web_search` throttle in Claude's Message Batches API is a per-organization limit on how fast batched requests call the web search server tool. The batch worker, which processes batch requests asynchronously, applies it so that highly concurrent processing does not exhaust the organization's web-search rate limit. The throttle has one cost to plan for: very large batches that depend on web search might take longer to complete.